**Stopping new Claude Desktop sessions from connecting automatically**

To have new Claude Code sessions in Claude Desktop start without connecting to your other devices, save a choice in the app. A saved choice not to connect holds even if `remoteControlAtStartup`, the setting for connecting at session start, calls for a connection. If Desktop prompts you about connecting new sessions, answer **Keep off**. Otherwise open **Settings > Code** or **Settings > Claude Code** and change the Remote Control dropdown to **Only start new sessions** or **Off**. Where a switch appears in place of the dropdown, turn off **Connect new sessions to Remote Control**.